**`mcpServers` / `mcp_servers` (Claude Agent SDK)**

`mcpServers` is the field of the TypeScript `Options` object that configures external tool servers for a Claude Agent SDK session. The matching field of Python's `ClaudeAgentOptions` is `mcp_servers`. Those servers connect the agent to external tools with MCP, the open standard from which the option takes its name. The field is optional and is passed with the rest of the options when the session starts.